**`helm upgrade` as a gate in step 3**

The sandbox chart's `helm upgrade` must succeed before you go further in the self-hosted Claude Managed Agents move to Agent Sandbox `v1beta1` on GKE. One failure has a defined remedy: when a conflict on `.spec.replicas` is the only error, repeat the whole of step 3 and add `--force-conflicts`:

```bash
kubectl -n cma delete sandboxwarmpools --all
helm upgrade cma kubernetes/chart --namespace cma -f cma-values.yaml --wait --force-conflicts
kubectl -n cma rollout restart deployment
```

Adjust the namespace, release, values files and `--set` options to the environment.